The session tool runner is the form of Anthropic's SDK tool runner that works with Managed Agents. When a Managed Agents session makes a custom tool call, the session tool runner runs the developer's tool for that call. Three SDKs include it: Python, TypeScript and Go. Tool runner support for Managed Agents is in beta for all models, on the Claude API and on Claude Platform on AWS.